**Arguments and result of `slack_channels.retrieve` (Python SDK)**

`slack_channels.retrieve`, part of the Claude Tag API beta for Claude Enterprise organizations, takes the channel's `slch_` ID as its first argument and `include_inherited=True` as a keyword. The values that apply in the Slack channel then appear on the result's `settings` attribute.

```python
client = anthropic.Anthropic()

channel = client.beta.organization.claude_tag.slack_channels.retrieve(
    "slch_011CZkZmRt4vNq8sHbYw2KdX",
    include_inherited=True,
)

print(channel.settings.instructions)
```

An Enterprise Admin API key with the `read:claude_tag` scope goes in `ANTHROPIC_API_KEY`.